Staff at a car-rental branch have two controls for their fleet agent: a stop button and a switch that takes away the tool for reassigning vehicles. After using either one, they find that reassignment requests vanish before anyone answers them.

In Claude Managed Agents sessions with async tools, the server can close a call before you answer. The agent starts scripts that make tool calls, and when the server ends a script, it closes that script's open calls. Examples are the agent ending the script and a `user.interrupt`, which ends all scripts on the threads it reaches.

Removing a tool from the primary thread's agent works differently. The server closes a waiting call to that tool, but the script continues. The stop button therefore ends the scripts, while the switch leaves them running. In both cases the server writes an error result for the closed call.